Knowing a document's path is enough to create it in a Claude Managed Agents (beta) memory store, but changing it later calls for a different handle: the `mem_...` ID. An application that saves a style guide as a memory (a stored text document) and expects to revise it needs that ID. Placement by `path` belongs to CreateMemory, while mutation by ID belongs to UpdateMemory, where `path` is one of the values that can be changed and not the way the document is found.